On Bedrock and Vertex, Claude Fable 5.1 (`claude-fable-5-1`) ties its 400 for edited conversation history to when an account or project first used Claude there. First use on or after August 31, 2026 means the 400 applies, while earlier accounts and projects might or might not get it. The underlying behavior is "preserved thinking", in which editing earlier turns invalidates thinking blocks. Its opt-in controls are a beta on the Claude API, Claude Platform on AWS, Bedrock and Vertex. Foundry support is unconfirmed.